**Q: My client already handles standard MCP authorization. Can I assume the scopes will be the same once a customer turns on Enterprise-Managed Authorization?**

That assumption isn't safe. Enterprise-Managed Authorization is the MCP extension in which an organization's identity provider (IdP) decides which MCP servers employees can reach. Tokens issued by enterprise IdPs may carry scope restrictions that differ from those in standard MCP authorization. Two things are required of an MCP client supporting the extension: it must respect the scopes on the tokens it receives, and it must handle scope errors gracefully when they occur.